**Preventing deletion from Claude on the web and Claude Desktop**

Claude on the web and Claude Desktop remain able to delete mail via the Microsoft 365 connector after an administrator disables `mail.delete` in the Claude for Outlook manifest. So does any Claude for M365 add-in that was deployed without the setting. Stopping those deletions takes a change in the connector settings of your Claude organization, where three tools need to be blocked:

* `outlook_trash_thread`
* `outlook_batch_delete_messages`
* `outlook_delete_draft`